Performant and Ethical are the fourth and fifth Quality Standards in the best practices summary of `marketplace-considerations.md`, the marketplace guidance of the plugin-dev plugin's command-development skill. A Claude Code slash command distributed through a marketplace is performant when it has reasonable speed and is resource-efficient. It is ethical when it respects privacy and user consent.